Where does the Claude API key go, and what has to be installed, when a Python developer starts Anthropic's customer support chatbot tutorial? The key belongs in an environment variable named `ANTHROPIC_API_KEY`. The interpreter must be version 3.10 of Python or a newer release. Three libraries complete the setup, and pip fetches them together:

```bash
pip install anthropic streamlit python-dotenv
```

Those packages are `anthropic`, `streamlit` and `python-dotenv`.